`anthropic.Anthropic(auth_token=customer_access_token)` builds an Anthropic Python SDK client whose Messages requests bill one customer in Claude Platform Linked billing (beta). The variable holds that customer's OAuth access token, and calls then look as usual:

```python
client = anthropic.Anthropic(auth_token=customer_access_token)

message = client.messages.create(
    model="claude-opus-5-6",
    max_tokens=1024,
    messages=[{"role": "user", "content": "Hello, Claude"}],
)
```

Run this line only after confirming that a token was found. Handed a null token, the SDK might fall back to your own credential, and the charge would land on you.